Paper or electronic, distributed or central, batched or ongoing processing: a trial protocol is expected to settle these three choices about data capture. It should also name the data standards or common data elements in use and say how soon case report forms (CRFs) are due. Fuller descriptions of source documentation, the CRFs, instructions for completing forms, and procedures for handling and monitoring data are left to another document, either the MOP or the data management plan. The NIH/FDA protocol template in Anthropic's anthropics/healthcare repository sets out this split under 10.1.9.1, "Data Collection and Management Responsibilities".